Re-explaining a research program to Claude, keeping up with new papers and judging a newly released model are three needs that one Claude Academy course answers with something the learner builds. The results are a workspace in which Claude knows the research, an agent that delivers a weekly report on new papers in the field, and a benchmark of five tasks. They come from AI Fluency for Scientists, currently in beta.